Two stock targets are calculated once a business owner says when the season ends. The uncapped one covers 60 days plus the lead time, and the capped one covers only the days between the order's expected arrival and the end date:

```
days_left       = season_end_date − expected_arrival_date
target_uncapped = (60 + lead_time_days) × sizing_velocity
target_capped   = days_left × sizing_velocity
```

The order is capped at the days left, but openly: the owner sees both figures and is told which is being ordered. These instructions to Claude come from Anthropic's inventory-planner skill in the Small Business plugin.